**Copying my `resources->add()` line to write the detach call, so the session ID goes first again, correct?**

The order changes for delete. In the Claude PHP SDK's beta Managed Agents methods, `add()` and `list()` take the session ID as the first positional argument. `delete()` takes the resource ID first and the session as the named argument `sessionID:`.

```php
$resource = $client->beta->sessions->resources->add(
    $session->id,
    type: 'file',
    fileID: $file->id,
);
$listed = $client->beta->sessions->resources->list($session->id);

$client->beta->sessions->resources->delete($resource->id, sessionID: $session->id);
```

Check which ID you pass, too. Detaching uses the `sesrsc_` resource ID that `add()` returned (`$resource->id`), which is different from the uploaded file's `$file->id`.